A reader of a trial forecast report should be told what each component of the simulation model is, and what each scenario assumes, in place of the model's internal names. Symbols such as θ, K, W and R, parameter ids, and the labels the model attached to components or scenarios count as its own private vocabulary and may not appear in the edited text. Claude receives this instruction from `copyedit_section.md`, the copy-editing prompt of Anthropic's Clinical Trial Forecast skill.